No thinking before the response, plus short updates between tool calls that return as thinking blocks: that is what "off" looks like on Claude Sonnet 5.5. A developer who asks for it with `{"type": "disabled"}` learns this from a 400 error, because the Claude API rejects that value for this model and describes the alternative in the message. The request succeeds with effort no higher than `high` and the type named `between_tools`:

```json
"thinking": {"type": "between_tools"},
"output_config": {"effort": "high"}
```